**Q: Doesn't removing sessions break practically every MCP server out there? I assumed they all depend on them.**

Removing sessions is a breaking change, and SEP-2567 (created 2026-03-11), the Model Context Protocol proposal that makes it, says so: anyone relying on sessions is affected. The evidence it cites suggests that this group is small. An automated survey took a random sample of 1000 open source MCP server repos and classified them by per-repo LLM analysis. In that sample, 90.0% had no application-level reference to the MCP session ID and needed no migration. The remainder referred to the session ID in transport boilerplate or setup, application state, gateway routing or auth binding, with migrations ranging from deleting one option to designing a replacement.